Support for 110+ languages, regional variants included, with no per-language surcharge: these are the coverage terms that Anthropic's case study reports for one of its e-commerce customers. The case study puts that customer's user base at more than 100 brands. The company is Reversia, a Paris-based platform that uses Claude to translate the stores of Shopify merchants.